**The context window in Claude Code**

The context window in Claude Code holds everything Claude knows about the current session. It contains the instructions the user gives, the files Claude reads while working, and the responses Claude has written so far. It also contains content that never appears in the terminal, so the text a user sees on screen is only part of what Claude is working from.